**Pulling pull request data into a slash command**

A reviewer needs a pull request's details, its changed files and its check status. A Claude Code slash command can fetch all three inline with `gh` calls, where `$1` is the PR number passed as an argument:

```markdown
!`gh pr view $1 --json title,body,author,files`
Files changed: !`gh pr diff $1 --name-only`
Test status: !`gh pr checks $1`
```

The command that does this declares `allowed-tools: Bash(gh:*), Read, Grep` and `argument-hint: [pr-number]`. It is the "Complete PR review workflow" example of a sequential workflow command in `advanced-workflows.md`, from the command-development skill in Anthropic's plugin-dev plugin.